An individual who wants Claude.ai to standardize laboratory instrument files does it by uploading a skill ZIP. The route is skills in Claude, then Add, then the upload option, and finally picking the downloaded file, which is the ZIP for Instrument Data to Allotrope. When neither skills nor Add can be found, code execution may be off in Settings, and Team or Enterprise users should ask their team admin.